An organization can be missing from the Claude Desktop account menu even though the user belongs to it. This happens when the user's current Enterprise Admin Console organization requires itself in the app and the missing organization doesn't do the same. If the app runs on the current organization's configuration with **Block other accounts after a member signs in** turned on, the missing organization has to be allowed as well. The setting both organizations need is **Require this organization in Claude Desktop**.